**Reasoning disappears when a transcript changes accounts**

Suppose a team records Claude Fable 5.2 conversations with one account and replays them with a second account that isn't linked to the first. The replayed conversations lose part of their history, because the Claude API drops what the first account's requests generated as reasoning: the thinking blocks. To avoid that, route each stored conversation through its originating account or through one linked to that account.